`items.multiagent.multiagent_20261001.advisor` is a read-only attribute of the `anthropic_beta_agents` data source in the Anthropic Terraform provider. It says whether the session's primary thread can consult an advisor model. Of its two nested attributes, `disabled` and `enabled`, the `enabled` block carries one read-only attribute, a String called `model` that holds the advisor model id:

```text
items.multiagent.multiagent_20261001.advisor
  disabled (Attributes)
  enabled (Attributes)
    model (String)
```